Task design checks are the part of an eval health audit that concerns the cases themselves. For an evaluation suite used with the Claude API, they cover three matters: what each case is asking, what counts as a correct answer, and whether the case set as a whole can distinguish between the systems being compared. The scaffolding and the scoring are handled by other groups, namely harness design and grader design.